Moving through a long list of Workspaces in the Claude API works by cursor: the caller names an object by ID and receives the adjacent page. Going forward from that object uses the `after_id` query parameter of List Workspaces (`GET /v1/organizations/workspaces`), and going backward uses `before_id`. Both are optional. Backward paging is unavailable while filtering by `user_profile_ids[]`, because the endpoint does not take `before_id` alongside that filter.